**Tool calls and openshell-policy's record**

The openshell-policy reference in anthropics/claude-quickstarts records proofs, decisions, stops and policy changes for NVIDIA OpenShell sandboxes, but it does not record tool calls. Its architecture document lists them under what the design does not cover. They are on the record elsewhere, in the Claude Managed Agents session's event stream, as `agent.tool_use` events that carry `evaluated_permission`.